**Why a git command that discards changes may be blocked in Claude Code**

A git command that discards changes can be held up in Claude Code until the working tree has been checked. This is the trade-off of a speed change made on November 19, 2026, in version 2.1.329, which shortened the wait for most requests in large repositories by running `git status` less often. The feature that changed was auto mode.